João Sobreira is a co-founder of Advolve, a company that automates digital marketing with Claude as its central orchestrator. In Anthropic's case study he linked the platform's design to the company's origins: “Our company is AI-native, so we built our entire system around having a trustworthy AI to handle all of the features we had in mind.” By his account, a trustworthy AI was the foundation of the whole system.